**Q: I want some checks to run just for one Claude Code subagent and others to run everywhere. Where do I put each kind?**

There are two places to configure hooks, and they match your two needs:

- **The subagent's frontmatter**, at the top of its markdown file. Hooks defined there run only while that subagent is active.
- **`settings.json`**. Hooks defined there are session-wide and also fire inside subagents. Tool events such as `PreToolUse` and `PostToolUse` fire for a subagent's tool calls the same way they do in the main conversation.

A SQL check for a `db-reader` subagent therefore belongs in its frontmatter, while a Bash check for the whole session belongs in `settings.json`. For a project-level subagent, frontmatter hooks run only after you accept the workspace trust dialog for the folder containing the agent file.